`assets-proxy.anthropic.com`, `hcaptcha.com`, `*.hcaptcha.com`, `captcha.claudeusercontent.com`, and `challenges.cloudflare.com` are needed for browser sign-in to Claude Code when preparing computers for Claude Enterprise's HIPAA configuration. `sso.claude.com` and `api.workos.com` are needed as well when the organization uses single sign-on. `auth.workos.com` is needed when the identity provider's single sign-on settings use that host. Allow each whole host through the proxy and firewall over HTTPS on port 443, and note that browser sign-in can need more hosts than these.